# How to Structure a Zoom Probe SDK Integration

These steps follow the Probe SDK validation notes in the partner-built Zoom plugin for Claude (GitHub repository anthropics/knowledge-work-plugins). The lifecycle patterns in steps 1 and 3 were confirmed against the `zoom/probesdk-web` sample, while steps 2 and 4 apply the notes' recommendations.

1. **Initialize first, then diagnose in stages.** The lifecycle seen in the sample starts with `Prober` initialization, and staged diagnostics come after it. Arrange your code in that order.

2. **Route renderer options through one shared utility.** Snippets are inconsistent about the key name in the video options. Some Zoom Probe SDK docs write it as `type`, but both the reference and the sample prefer `rendererType`. The notes advise normalizing renderer options through a shared utility in your app, which gives the key name a single place to be settled when a teammate copies a snippet that uses `type`.

3. **Implement cleanup and stream handling.** The notes describe the SDK's cleanup and stream lifecycle methods as critical for stable page behavior, so include them in the integration alongside the diagnostic calls.

4. **Maintain your own browser matrix.** A browser matrix is a table of the browsers your team tracks for quality assurance (QA). The notes recommend that it live in your own QA docs and that you update it quarterly.